Claude for Manufacturing, a plugin in Anthropic's claude-plugins-official repository, sorts the assumptions in an outbound document into two kinds. An assumption the recipient needs stays in; the plugin's example is "priced for delivery to your Fairview dock." An assumption that reveals policy, such as "no customer was named, so the default margin applies," moves out to the internal cost sheet. There it serves the estimator just as well and tells the customer nothing.